`outcome_evaluations[].result` on a Claude Managed Agents (beta) session object reports the status of an outcome, the rubric-graded target the agent is working toward. It is read by polling `GET /v1/sessions/{session_id}`. In the Python SDK:

```python
session = client.beta.sessions.retrieve(session.id)

for outcome in session.outcome_evaluations:
    print(f"{outcome.outcome_id}: {outcome.result}")
```

Before an evaluation completes, the value is `pending`, `running` or `evaluating`. The alternative to polling is to listen for `span.outcome_evaluation_end` on the event stream.